A backend developer at a podcast network has been asked to sketch, on one whiteboard, how a pile of stored episodes will become text in the company's search index. He needs the order of operations before he writes any code.

The scribe skill in the partner-built Zoom plugin for Claude (GitHub repository anthropics/knowledge-work-plugins) lays out the Zoom Scribe batch pipeline in five steps:

```text
submit batch job
  -> receive job_id
  -> poll /jobs or wait for webhook
  -> inspect /jobs/{jobId}/files
  -> ingest transcript outputs
```

Submission returns a job_id, which identifies the job. The third step offers a choice: his service can poll `/jobs`, or it can wait for a webhook instead. Next it inspects `/jobs/{jobId}/files` for that job, and only then ingests the transcript outputs into his index.